**Starting minimal and growing an MCP implementation**

A Model Context Protocol (MCP) client or server can begin with the minimal functionality that the core protocol requires and take on more later. Extra capabilities are negotiated when they are needed, and protocol extensions are one route for negotiating them. Clients and servers can change on separate paths, with backwards compatibility preserved. In specification version `2026-07-28`, this is the design principle that features can be added progressively to both servers and clients.